Managing how calls are routed in Zoom Phone involves adding or updating auto receptionists, deleting non-primary ones, changing an auto receptionist's IVR, editing or deleting call queues, and adding or removing group call pickup objects. The Zoom plugin in anthropics/knowledge-work-plugins, a Claude plugin for building Zoom integrations, includes a reference of classic OAuth scopes, and it lists all of these APIs under the all-users scope `phone:write:admin`.